The Uber Eats plugin, listed in the Claude marketplace at claude.com/marketplace/plugins/uber-eats, names two tools under the "Tools" heading of its page. The first is `search` and the second is `publish_analytics`. They appear below the listing's description of the plugin, which covers searching and browsing nearby restaurants and dishes and getting food delivered.